An MDM (device management) profile still matters on a device whose Claude Desktop is managed from the Enterprise Admin Console on a third-party (3P) deployment. When the device has both, the app continues to read a few keys from the profile. The network proxy keys are one example, and the console can't set them.